**The email-agent demo and its first release**

The repository anthropics/claude-agent-sdk-demos contains a demo called email-agent. The demo keeps a changelog, a running record in which all notable changes to the project are documented. Two public conventions shape that record. Its layout is based on Keep a Changelog 1.0.0 (https://keepachangelog.com/en/1.0.0/), and the project's version numbers adhere to Semantic Versioning 2.0.0 (https://semver.org/spec/v2.0.0.html). The first convention concerns how changes are written down, and the second concerns how releases are numbered.

The earliest numbered entry is version 1.0.0, dated 2025-08-01. That version was the initial release of what the project called the Email IMAP Search Script. IMAP, the Internet Message Access Protocol, is a standard way for a program to access mail held on a mail server, and the name of the script describes its job: version 1.0.0 added support for searching email over IMAP with various criteria.

The language of that release was TypeScript. Its implementation came with a class named `EmailSearcher`, spelled as one word with a capital E and a capital S. Alongside the code, the 2025-08-01 release delivered email search examples and documentation.

A reader who wants to summarize the release in one line can do so from these points: on 2025-08-01, email-agent 1.0.0 introduced a TypeScript script, with an `EmailSearcher` class, for IMAP email search by various criteria.